Tomás, a data engineer, works on three remote Linux machines. Whenever Claude acts differently on one of them, he opens a terminal, logs in and reads that machine's configuration by hand to see what is set there.

Claude Desktop can show him this directly. Version v18.35363.2 (2026-12-04) added a list of saved SSH connections to the `settings.json` page in Settings, so you can view a host's Claude Code settings. Tomás opens Settings, goes to the `settings.json` page and finds the saved connection for the machine in question.

The list is unavailable in three cases: in third-party deployments, where `allowedWorkspaceFolders` is set, and where a HIPAA restriction applies. If Tomás doesn't see his saved SSH connections on that page, one of those conditions may hold for his installation.